# Decision guide: answering yes or no from a hook (TypeScript Agent SDK)

Several hook events in the TypeScript Agent SDK let a hook give a verdict, and each uses its own vocabulary inside `hookSpecificOutput`, the event-specific part of a synchronous hook's return value. Pick the shape by `hookEventName`.

| Event | Verdict field | Values |
|---|---|---|
| `PreToolUse` | `permissionDecision` | `"allow"`, `"deny"`, `"ask"`, `"defer"` |
| `PreModelSwitch` | `permissionDecision` | `"allow"`, `"deny"`, `"ask"` |
| `PermissionRequest` | `decision.behavior` | `"allow"`, `"deny"` |
| `Elicitation`, `ElicitationResult` | `action` | `"accept"`, `"decline"`, `"cancel"` |

**Gating a tool call.** Use `PreToolUse`. Alongside the verdict it accepts `permissionDecisionReason`, `updatedInput` (a `Record<string, unknown>`) and `additionalContext`.

```typescript
return {
  hookSpecificOutput: {
    hookEventName: "PreToolUse",
    permissionDecision: "deny",
    permissionDecisionReason: "This tool is disabled for the demo.",
  },
};
```

**Gating a model change.** With `PreModelSwitch`, `"allow"` proceeds, `"deny"` cancels the switch and `"ask"` asks the user to confirm; `permissionDecisionReason` is also available. The confirmation appears only for `/model` in an interactive session. On any other surface, `set_model` requests included, `"ask"` counts as a refusal.

**Answering a permission request.** `PermissionRequest` output must contain a `decision` object. The allow form may add `updatedInput` and `updatedPermissions` (`PermissionUpdate[]`), and the deny form may add `message` and the boolean `interrupt`.

**Responding to an elicitation.** Both elicitation events, whose inputs identify an MCP server through `mcp_server_name`, take an optional `action` and an optional `content` of type `Record<string, unknown>`.